While tidying his workstation, Emeka, a systems administrator, finds unfamiliar dated files with long hashes next to Claude Code's list of installed plugins. He considers writing a cron job to clear them.

They are copies that Claude Code keeps under the plugins root (`~/.claude/plugins` unless `CLAUDE_CODE_PLUGIN_CACHE_DIR` is set). Before it drops install records that no version of Claude Code can use, or rebuilds an `installed_plugins.json` it can't read, it saves a dated copy. The file names follow two patterns:

```
installed_plugins.set-aside.<date>.<hash>.json
installed_plugins.unreadable.<date>.<hash>.kept
```

`installed_plugins.json` is the record of each plugin install, with its `scope`, `installPath`, and `version`, so the copies show what existed before the change. Emeka needs no cleanup job, because these files age out on the schedule set by `cleanupPeriodDays`.